**How to configure token caps, prices and models in Claude Desktop**

These steps use Claude Desktop's managed configuration, the settings that an administrator deploys to an organization's devices.

**1. Choose the reset period, the default model and the help links.** Claude Desktop v20.24353.0 (2027-01-05) added four keys for this. In JSON, for a local file or bootstrap configuration:

```json
{
  "tokenLimits": { "windowPeriod": "monthly" },
  "models": { "defaultModel": "<string>" },
  "appearance": {
    "usageLimitRequestUrl": "<string>",
    "helpContact": { "name": "<string>", "email": "<string>" }
  }
}
```

`windowPeriod` accepts `hours` or `monthly`. The MDM names are `inferenceTokenWindowPeriod`, `defaultModel`, `usageLimitRequestUrl` and `organizationHelpContact`.

**2. Learn when users hit the cap.** Release v20.12914.0 (2026-12-31) made the app send `custom3p_token_limit_reached` to the organization's collector when a user reaches `inferenceMaxTokensPerWindow`. Set `otlpEndpoint`, and leave `otlpDesktopLogLevel` at something other than `off`, because the event needs both.

**3. Enter rates.** In v20.24353.0, entries of `inferenceModelPricing` gained `cacheWrite1hPerMtok` for 1-hour cache writes and `longPrompt` for long prompts. The ceiling of `inferenceModelPricingMultiplier` rose from 1 to 10. Check the installed versions first: older ones ignore a multiplier above 1 and can block WSL (Windows Subsystem for Linux) sessions.

**4. Order the model list with care.** With v20.12914.0, an edited `inferenceModels` list began to reach a running app without a restart, unless a setting that needs a restart changed too. Moving another model to first place replaced most users' earlier picks for new tasks and Code sessions. Projects and Code folders with a pick of their own kept it.